A Claude Cowork plugin, as Jamf software engineer Nick Benyo described it to Anthropic, is a bundle of related skills and configurations that ships as a unit. He said Jamf was looking at plugins as a way to put guardrails around how data gets queried, with rules set through the MCPs a plugin includes and the logic in its skills. In his example, a plugin might route to the data warehouse first for anything historical or aggregated, and reach live sources only when a request needs real-time data. That keeps API load down, keeps responses fast, and spares the user from thinking about where the data came from.